**Q: If I hand Claude a biotech's filings, trial protocol and patents, what do I get back? And can I invest on the strength of it?**

From those documents Claude can produce four things: an integrated research memo, a downloadable financial model, an interactive scenario dashboard, and a patent cliff timeline that maps patent expirations against cash runway and the projected revenue ramp.

Don't treat the output as advice, though. Claude is a research tool, not a financial advisor. Its analysis surfaces findings and structures scenarios based on the documents and assumptions you provide. All projections reflect those inputs and may not match actual outcomes. Consult a qualified financial professional before making investment decisions.